A research assistant app that wants citations in Claude's answers about an uploaded paper requests them in the message, on the block that references the paper. With the Anthropic Python SDK (0.124.0 or later, no beta header), where `paper` came from `client.files.upload(...)`:

```python
content = [
    {"type": "text", "text": "What method did the authors use?"},
    {
        "type": "document",
        "source": {"type": "file", "file_id": paper.id},
        "citations": {"enabled": True},
    },
]
```

This list becomes the `content` of the user message in `client.messages.create(...)`. The optional field that does the work is `citations` on the `document` block, set to `{"enabled": True}`. Files API references like this one aren't offered on Google Vertex AI or Amazon Bedrock.